Citations, Anthropic's API feature for tying Claude's answers to specific sentences and passages in source documents, was announced as available for two models. Anthropic's announcement, dated June 23, 2025, listed them as the new Claude 3.5 Sonnet and Claude 3.5 Haiku, and it directed developers to the documentation to start using the feature.